**Why ffplay and ffmpeg need explicit format flags for Zoom raw data**

A raw YUV or PCM file has no header, so the format must be supplied by hand whenever ffplay plays the file or ffmpeg converts it. For video that means flags such as `-video_size`, `-pixel_format` and `-f rawvideo`, and for audio it means `-f s16le`, `-ar` and `-ac`. This rule applies to the video and audio a developer captures with the Zoom Meeting SDK for Windows, and it is stated in the zoom-meeting-sdk-windows skill of the partner-built Zoom plugin in anthropics/knowledge-work-plugins.